**`CLAUDE_CODE_MCP_STARTUP_WAIT_MS` set to `0`**

`CLAUDE_CODE_MCP_STARTUP_WAIT_MS` set to `0` does not remove every wait for MCP (Model Context Protocol) servers in Claude Code 2.1.284. That release changed the non-interactive first turn so that it still waits up to 2s for servers that are connecting. The wait applies to servers named by `--allowedTools` or by an `mcp_tool` hook.